**Q: I'm new to the Zoom plugin for Claude. When a Zoom tool call breaks, where is the error actually coming from?**

It can come from either of two layers. The Zoom MCP Server error-codes reference, part of the `zoom-mcp` skill in the partner-built Zoom plugin in anthropics/knowledge-work-plugins, says errors can surface from the MCP protocol layer or from the underlying Zoom API-style behavior behind a tool call. Protocol-layer errors carry numeric codes such as `-32001`, `-32602` and `-32603`. Errors from the Zoom side can arrive in the result payload of a call that passed the protocol layer, for example an upstream status code 400 with the message `invalid param`.